**Q: What license covers claude-code-playground, and does it apply to every file in every entry?**

The anthropics/claude-code-playground repository is licensed under the Apache License, Version 2.0, and the text is in its `LICENSE` file. That license does not necessarily cover everything inside an entry, though. Individual entries may include third-party components that come under their own licenses, and where that is the case it is noted in the entry itself. Before reusing a demo, skill or mod from the repository, check that entry for any such note in addition to reading the repository-level `LICENSE`.